A new lab manager is writing down which tools each researcher relies on. One postdoc says she downloaded her research tool as its own program. Another ran an install command on Linux. A third installed nothing and says the organization added it to Claude for him. All three call it Claude Science.

How each person got it reveals which one they have. Downloading a separate app called Claude Science, or running its install command on Linux, means the Claude Science desktop app, which has closed. That covers the first two postdocs. When a person or their organization added Claude Science to Claude, and it is used on claude.ai or in the Claude desktop app, it is the current Claude Science. That is the third researcher. The first two can add a copy of their app work to Claude at claude.ai/move-claude-science, though on Team and Enterprise plans an admin may need to allow it first.